**Q: I'm about to remove and reconnect a Claude Tag authorization server. What should I write down first, and where do I find each piece?**

Gather values from four places before you click **Remove**:

- **Your own records:** the **Resource**, **Scope**, and **Allowed API paths**, because the console doesn't display them.
- **The server's row in the Authorization servers table:** the token endpoint, access bundle, allowed hosts, and the audience if one is shown.
- **The connection's Edit connection dialog:** any **Methods** and **Path prefixes** limits, which the new connection won't have until you set them again.
- **The connection's row in the connector's Access from table:** the places where the connection applies.

Also check whether the server's bundle can be chosen again, since the **Access bundle** list leaves some bundles out.